**Does declining the terms cost a company its exemption?**

It doesn't. On Claude Platform, eligible **Internal use** organizations of an approved company get the data retention exemption either way. That exemption allows supported Covered Models (models that require data retention) to be used under Legacy zero data retention in an organization that already has it and doesn't have HIPAA readiness turned on. What declining does rule out is Enterprise Data Controls and Enterprise Frontier Safeguards: using either depends on accepting the Enterprise Frontier Safeguards (EFS) terms. EFS is in beta.